# Choosing a fix for a problem PDF: a decision guide from Anthropic's PDF skill

Anthropic's anthropics/skills repository on GitHub contains skills, which are folders of instructions, scripts and resources that Claude loads to handle specialized tasks. The PDF skill's advanced reference, `skills/pdf/REFERENCE.md`, has a troubleshooting part that addresses three common issues: encrypted PDFs, corrupted PDFs, and text extraction trouble with scanned PDFs. Each has its own tool.

**If the file is password-protected, use pypdf.** Open it with `PdfReader`, test `reader.is_encrypted`, and call `reader.decrypt` with the password only when that test is true. A try/except block catches any error and prints it after the words "Failed to decrypt".

```python
from pypdf import PdfReader

try:
    reader = PdfReader("encrypted.pdf")
    if reader.is_encrypted:
        reader.decrypt("password")
except Exception as e:
    print(f"Failed to decrypt: {e}")
```

**If the file is corrupted, use qpdf.** This is a command-line tool, and the reference's repair consists of two commands run in this order:

```bash
qpdf --check corrupted.pdf
qpdf --replace-input corrupted.pdf
```

**If the file is a scan and text extraction gives trouble, fall back to OCR.** Optical character recognition (OCR) reads text from pictures of pages. The reference's function `extract_text_with_ocr` turns the pages into images with pdf2image, passes each image to pytesseract, and joins the results into one string.

```python
import pytesseract
from pdf2image import convert_from_path

def extract_text_with_ocr(pdf_path):
    images = convert_from_path(pdf_path)
    text = ""
    for i, image in enumerate(images):
        text += pytesseract.image_to_string(image)
    return text
```

The encryption and OCR fixes are Python code, while the corruption fix runs in a shell.